**What an included `SKILL.md` gives Code Review**

An included `SKILL.md` supplies only its body to Claude Code's Code Review when the root `REVIEW.md` pulls it in with an `@` line. Anything a review needs from the frontmatter, such as the conditions that `description` gives for using the skill, must be repeated in the body. Needed material from scripts, linked files, or `@file` references must be copied into `SKILL.md`. Links and `@file` references to repository files reach the review as plain text or a placeholder, so say in words what they point to.